An insurance-quote chatbot works from a developer's laptop, but the deployed copy gets HTTP 403 errors when it calls Claude Models on Google Cloud (Anthropic managed), the Claude API that Anthropic runs and a Google Cloud project reaches.

The path of a request shows where to look. Google Cloud handles access through its gateway at `claude.googleapis.com`, which does three things in order for each request:

1. It checks the Google Cloud credentials.
2. It checks that the caller holds the IAM permission the request needs.
3. It forwards the request to Anthropic, which validates it.

When the caller lacks the IAM permission in step 2, Google Cloud returns an HTTP 403 error before anything is forwarded. The developer should therefore check which identity the deployed chatbot runs as and grant it an IAM role that holds the needed permission.